A tax preparer has two requests on her desk: one client wants holdings broken out wallet by wallet, and another wants to see how cost figures moved between periods. She asks which TRES Finance export suits each.

The tres-cost-basis skill in the TRES Finance plugin for Claude Code says the cost-basis-related report types include:

- `COST_BASIS_STACK_PER_ACCOUNT`: inventory lots grouped by wallet
- `COST_BASIS_STACK_PER_ASSET`: inventory lots grouped by asset
- `COST_BASIS_INVENTORY`: full inventory detail
- `COST_BASIS_ROLL_FORWARD`: period-over-period roll forward
- `REEVALUATION`: reevaluation records, meaning adjustments to the fair market value of lots at a point in time

The first type fits the wallet request, and the roll forward fits the second. The chosen type is passed as `exportFormat` in the `organizationBalance` query, for example `"exportFormat": "COST_BASIS_STACK_PER_ASSET"`.